**Q: Unpaid Intern plugin: which slash commands?**

The Claude marketplace listing for Unpaid Intern shows six: /briefing, /bro, /capture, /close, /connect and /debrief. In brief, /briefing covers the day, including the calendar and what needs the user. /bro re-explains the last answer as if the user had got lost. /capture logs one commitment with owner, date, deliverable and source. /close produces a day log and the first move for the next session, among other things. /connect handles connecting a work tool or fixing one that won't connect. /debrief turns a transcript or notes into decisions, follow-ups, a meeting row and sources.